**If Claude writes a note on my Mac, will I see it on my iPhone? I'm not carrying a laptop to the gym.**

You will, provided Apple Notes is syncing over iCloud. The "Read and Write Apple Notes" desktop extension runs in the Claude desktop app on a Mac, and Claude uses it to write to the Apple Notes app on that computer. iCloud sync is what carries the note from there to your iPhone. So you can ask Claude on the Mac to save a workout routine as a note, then pull up the same routine on your phone while you exercise. The condition to check is that Notes is syncing over iCloud.